Every time Claude drafts a workout for him, Tomás, a restaurant line cook, selects the text, copies it, opens Apple Notes on his Mac, creates a new note and pastes it in. He would rather skip those steps.

The "Read and Write Apple Notes" desktop extension removes them. It is a connector that runs in the Claude desktop app on a Mac and lets Claude save content straight into Apple Notes, with no downloading or manual copying. Tomás sets it up like this:

1. Install the Claude desktop app on the Mac.
2. Open Settings > Connectors > Browse connectors > Desktop extensions.
3. Connect "Read and Write Apple Notes".

After that, he asks Claude to save the routine to his Notes app, and Claude writes the note itself.